"Send to cloud" was an option on the suggested-task cards in the Code tab of Claude Desktop. Third-party deployments cannot use it, so v2.31226.0 (2026-10-08) removed the option from those cards in such deployments. The removal was listed among that release's third-party changes.